Software that sits between an application and Claude can break a Claude Opus 5.6 rollout in two ways: it might turn away the unfamiliar ID, or it might send settings the model rejects. Both risks belong to frameworks and gateways that adjust requests per model ID, so check that the release in use recognizes `claude-opus-5-6`. A missing model constant is a separate tooling gap, closed by installing the latest SDK version. Crossing into a new major SDK version adds a migration to API version `2026-10-21`.